A product manager for a sales dashboard wants meeting details to load even for reps who never granted access to recordings, and he wants the app to know what was left out and why.

The partner-built Zoom plugin for Claude (`anthropics/knowledge-work-plugins`) covers this in its authorization-patterns reference with `executeWithDegradation`, an example for a developer's own backend. His developers mark the recordings step as optional with `required: false`. If the token lacks that step's scopes (OAuth permissions), the function logs a warning, records the skip and continues with the rest of the chain instead of failing:

```javascript
console.warn(`Skipping ${op.name}: insufficient permissions`);
results.push({
  name: op.name,
  skipped: true,
  reason: 'insufficient_permissions',
  required_scopes: op.requiredScopes
});
continue;
```

The recorded entry names the step, flags it with `skipped: true`, gives the reason `insufficient_permissions` and lists the scopes the step needs under `required_scopes`.